**State left behind by `api_key_requester_unconfirmed`**

The Claude API error `api_key_requester_unconfirmed` (HTTP 403) leaves different results depending on the operation it interrupted. An API key that was being updated does not change. A service account that was being archived is archived, but some of its API keys are not. A user who was being removed is still a member, though they may be signed out and some of their API keys may be turned off. The same request can safely be sent again.